**Page methods for manual pagination (Anthropic Python SDK)**

`.get_next_page()` fetches the following page of a Claude API list result, `.has_next_page()` reports whether one exists, and `.next_page_info()` returns the details used to fetch it. All three are called on the page that a list method returns and give more granular control than looping over everything. In async code, the list call and `.get_next_page()` need `await`; non-async code drops it.

```python
# Async usage
first_page = await client.messages.batches.list(limit=20)

if first_page.has_next_page():
    print(first_page.next_page_info())
    next_page = await first_page.get_next_page()
```